`dontAsk` mode in Claude Code lets most pre-approved calls run, but neither an allow rule nor a `PreToolUse` hook can approve the following:

- Recognized `rm` and `rmdir` critical-path removals, such as `rm -rf /` and `rm -rf ~`.
- Reads from a network path.
- The first file transfer from your computer to each supporting connector other than Google Drive, Gmail, and Microsoft 365.
- Subscriptions to MCP events.